Omar, a sales rep, would like a small reminder at the top of his screen of what he is currently doing. In Claude Duet for Mac, the setting is "Show your status in the menu bar," in Settings > General.

It is off by default, and he must first turn on "Show Claude Duet in the menu bar." Once on, a short status like "In a call" appears only in his own menu bar.

To produce the status, the app checks:

- When he last typed, clicked, or scrolled
- The app in front
- Other apps' microphone use and calls
- Screen mirroring, screen lock, sleep, the screen saver, and user switching
- Connected displays, power, and time zone